A usage-display tool, or any other program besides Claude Code that is able to use your saved Claude Code login, may be behind repeated logouts. You can test this by closing that program and signing back in with `/login`. An end to the logouts tells you to prevent the program from launching in future. This check applies when Claude Code keeps reporting `Login expired`.